A Claude Code user who wants automation rules is pointed by the claude-automation-recommender skill to a plugin that creates hooks (automatic actions) from conversation patterns. The name of that official plugin is hookify. The skill, which is part of the claude-code-setup plugin in anthropics/claude-plugins-official, records the pairing under the signal "Want automation rules".